**Q: For the leftover "pause" state in the long-horizon coding agent demo, the obvious move seems to be overwriting it at startup. Did anyone try that, and what was the catch?**

A: That was the first attempted fix recorded in LEARNINGS.md of the archived repository anthropics/riv2025-long-horizon-coding-agent-demo. The problem was a stale `agent_state.json` on EFS (Amazon Elastic File System) holding `desired_state: "pause"` from a completed session. The attempt made this call before starting the `claude_code.py` subprocess:

```python
_set_agent_desired_state("continuous")
```

The catch is that the function only updates the file if it already exists. When the file is absent, such as on fresh EFS or a first-ever run, the call is a no-op. The fix later applied in `bedrock_entrypoint.py` deletes the stale file rather than updating it.